**One of our self-hosted workers got hard-killed mid-session last night. What did we lose, and is there anything to tidy up before we carry on?**

If the session had a memory store attached, any memory edits that had not yet synced are gone. A worker for Claude Managed Agents (beta) that is killed before its teardown never performs its last upload.

Cleanup depends on the host. On a long-lived host, the store's directory stays behind under `/mnt/memory/`. Remove it before the next session that attaches the same store. A leftover directory is one cause of the worker log message `something already exists at the memory store's path`, which can also mean a running session still uses that path, so check first.

If each sandbox serves a single session and is then thrown away, no cleanup is needed.